A coding agent whose job does not involve the web should run with both web tools of the Claude Managed Agents toolset disabled. In Go, each tool is switched individually, so one per-tool entry covers fetching and another covers searching. The entries use the `OfWebFetch` and `OfWebSearch` variants with `Enabled: anthropic.Bool(false)`, and they sit in `Configs` on the toolset given to `client.Beta.Agents.New`.

```go
OfAgentToolset20260401: &anthropic.BetaManagedAgentsAgentToolset20260401Params{
    Configs: []anthropic.BetaManagedAgentsAgentToolConfigParamsUnion{
        {OfWebSearch: &anthropic.BetaManagedAgentsWebSearchToolConfigParams{
            Enabled: anthropic.Bool(false),
        }},
        {OfWebFetch: &anthropic.BetaManagedAgentsWebFetchToolConfigParams{
            Enabled: anthropic.Bool(false),
        }},
    },
},
```